Claude's Microsoft 365 connector is added for a work or school account in three steps, once the admin has finished setup:

1. Find Microsoft 365 in the list and click "Add."
2. Choose "Work or school account," if asked.
3. Sign in with that account when prompted.

After Microsoft 365 is connected to the Claude account, it also works on Claude for iOS and Claude for Android.